# Lint rules for a shared Claude request builder

Our internal library assembles Claude Messages API requests that use prompt caching, which reuses a stored prefix made of tools, system and messages. These checks run before a request leaves.

**CACHE-1 (error): unknown cache type.** Reject any `cache_control` type other than `ephemeral`, the only one supported. A longer life comes from setting the 1-hour duration. Without it, an entry lasts 5 minutes.

**CACHE-2 (error): mark on an uncacheable block.** Flag a mark on an empty text block, which can't be cached. Flag a mark on a sub-content block such as a citation, and suggest the top-level block. For citations, that is the document content block serving as their source material.

**CACHE-3 (info): `tool_choice` differs from the previous turn.** Only message blocks are invalidated, and cached tools and system remain valid. Raise the level to a warning when a tool's name, description or parameters differ, since that invalidates all three levels.

**CACHE-4 (warning): thinking configuration differs.** The thinking mode, and `budget_tokens` in extended mode, are rendered into the prompt. A change always invalidates the messages cache. The rule's message must not promise anything about tools and system, because those are invalidated only on models that render the configuration ahead of them.

**CACHE-5 (warning): thinking blocks altered.** Thinking blocks carry Claude's reasoning from earlier turns. Those that the receiving model can read keep the cache intact when passed back unchanged. Should the API drop a block that isn't preserved on a request, the prefix changes from that position onward for that request. The messages cache is invalidated, and tools and system are not.